A dedicated line with few contacts, confirmed by a user who insists, is the case in which Claude is told to go along with a request for the `pairing` policy on the iMessage channel for Claude Code. Before that point, Claude should resist and explain that pairing auto-replies to every contact who texts the Mac. An agreement of this kind counts as a one-off rather than a recommendation, according to the `/imessage:configure` skill.